**`file_name`, `size_bytes`, and `text` on an Inference hooks `attachment`**

`file_name` gives the original file name or path, and `size_bytes` gives the size of the original file. The `text` field holds the attachment's text content when available, such as extracted document text, an audio transcript, or link metadata. These belong to the `attachment` block of Inference hooks (Claude Enterprise only), and any of them can be `null` when the value isn't known. For an image, `file_name` and `text` are both `null`.